Message threads have their own rules under client-side fallback, Claude Platform's beta SDK middleware for retrying refusals on listed models, and one retry failure sends a developer to those rules. Sorting a 400 on a retry therefore begins with reading the error. If it names a field the fallback model doesn't accept, the fix is another value or `null` on that model's fallback entry. The message-thread rules are the ones to follow when the error reads `thread_fingerprint_mismatch`.